Risk ordering is how latency options are listed for a Claude API project that has no eval to test answer quality. Options least likely to change the answers go at the top, and the ones that most need a quality check are marked. A high position on the list means lower risk only. It does not mean the option is safe, since no latency change is safe while its effect on quality remains unchecked.